How a spend limit increase request ended and who decided it can be read from the request object in the Claude API's beta organization API. The person or actor who approved or denied the request is in `resolved_by`, and the manner of resolution is in `resolution`, which is `null` for a pending request. A date-time string appears in `resolved_at`. Code should allow for null in `resolved_by` and `resolved_at` too. All three fields belong to `BetaSpendLimitIncreaseRequest`.